**`claude_code_roi_full.md`**

`claude_code_roi_full.md` is the complete implementation guide in the GitHub repository anthropics/claude-code-monitoring-guide, which holds the Claude Code ROI Measurement Guide on return on investment (ROI) for Claude Code. The repository's README sends new readers to this file under Getting Started, saying that it offers detailed setup instructions, real-world examples and actionable insights for their organization.